Files left behind by deleted sessions, or by sessions lost in a restore, might not survive a Kubernetes upgrade of self-hosted Claude Managed Agents from 0.16.0 or earlier. The time to save them is before the old release is stopped, because the loss is permanent. What the upgrade can remove is the `/workspace` volume of each such session.